**Seeing why Claude called a tool**

A developer may want to know why Claude Sonnet 5.5 fetched weather data instead of answering from what it already knew, how it moved through a task needing several tool calls, or what it made of a result such as "60, Foggy". The Claude API can expose that reasoning in thinking blocks, whose text is readable when `thinking={"type": "adaptive", "display": "summarized"}` is sent. Expect that requests may use more tokens and take longer to answer. The combination that provides this visibility is extended thinking used together with tool use.